"Which of our uploaded manuals are taking the most room?" asks the owner of an appliance-repair chatbot. The developer has been guessing from local copies, some of which no longer exist.

She can read the answer from the Claude Files API. In the TypeScript SDK, each file object produced by `client.files.list()` includes `id` (the file ID), `filename` (the file's name) and `size_bytes` (the size in bytes). Those three fields are enough for a size report:

```typescript
import Anthropic from "@anthropic-ai/sdk";

const client = new Anthropic();
let total = 0;

for await (const f of client.files.list()) {
  total += f.size_bytes;
  console.log(f.id, f.filename, f.size_bytes);
}
console.log(`Total: ${total} bytes`);
```

For comparison, storage is limited to 1 TB per organization and 500 MB per file. The call needs SDK 0.119.0 or later with no beta header, and the Files API is unavailable on Amazon Bedrock and Google Vertex AI.